`TLS certificate reloaded` is the proxy log line to wait for when you replace the certificate authority (CA) of a Claude Enterprise MCP tunnel on Docker Compose, whether setup created the CA or you supplied it with its key. From the deployment directory, rerun this command until the line appears with a time after setup ran:

```bash
docker compose logs --since 1h mcp-proxy
```

If 2 minutes pass without the line, create the proxy and tunnel client containers again instead. An install with added hosts also needs the new certificate copied to each host.